**Registering an approval handler in Python**

To ask a user before Claude runs a tool in a Python application built on the Claude Agent SDK, first write an async function whose arguments are `tool_name`, `input_data` and `context`. That function asks the person and reports whether the call is allowed or denied. Then hand the function to the SDK by setting it as `can_use_tool` when constructing `ClaudeAgentOptions`, a class that comes from the `claude_agent_sdk` package.

```python
from claude_agent_sdk import ClaudeAgentOptions


async def handle_tool_request(tool_name, input_data, context):
    # Ask the user, then return the decision
    ...


options = ClaudeAgentOptions(can_use_tool=handle_tool_request)
```